**Iterating on an MCP app widget in an ordinary browser tab**

Skipping the ⌘Q-and-relaunch cycle of Claude Desktop takes one extra server route. That route swaps the `/*__EXT_APPS_BUNDLE__*/` placeholder in the widget HTML for a fake `globalThis.ExtApps` object:

```ts
res.type("html").send(widgetHtml.replace("/*__EXT_APPS_BUNDLE__*/", shim));
```

When the widget calls `connect()`, the fake reads the `payload` query parameter and passes it to `ontoolresult` as text. Opening `http://localhost:3000/widget-preview?payload={"rows":[...]}` then shows the widget with standard devtools at hand. Anthropic's build-mcp-app skill presents this as its widget dev loop, served at `/widget-preview`.